Two colleagues building a chess-opening coach in Python agree that resending a long repertoire book at full price is wasteful. One wants a single switch for the whole request, and the other wants to choose exactly which text gets reused.

Both are describing prompt caching in the Claude API, which can be turned on in two ways. Automatic caching is the recommended route: `cache_control` is passed as a top-level request parameter, and the last cacheable block in the request is cached. Manual cache control is meant for fine-grained control: `cache_control` goes on specific content blocks.

```python
# Automatic (recommended): an argument to client.messages.create
cache_control={"type": "ephemeral"}

# Manual: a key on a chosen content block
system=[{
    "type": "text",
    "text": repertoire_book,
    "cache_control": {"type": "ephemeral"}
}]
```

Starting with the automatic form is sensible unless they need to pick the block themselves. Either way, caching is a prefix match, so altering any byte invalidates whatever comes after it.